Some effects in a Claude API application show up only after many conversational turns or during an agentic run, and one-prompt, one-answer test cases will never capture them. The gap also runs the other way: cases built as long conversations or agent tasks fail to capture what appears only in single-turn use. An eval author therefore compares how the tests interact with the model against how production does. The eval health checklist for Claude Platform names the property being compared the interaction shape.